Kenji builds a quiz app that sends multiple-choice questions to the Claude API and wants back nothing more than a letter. The replies keep running on into explanations, so he trims them in his own code. A request parameter can cap the reply itself. According to the evaluation output in the Claude Cookbook's retrieval augmented generation guide (July 2, 2024), setting `max_tokens` to 1 limits Claude's response to a single token, a token being a unit of the model's output.

```json
"max_tokens": 1
```

Kenji adds this to the request. It is a request parameter, although one answer graded in that evaluation loosely called it a header. With the value at exactly 1, the response ends after one token.